**Briefing: Entendre in the Claude marketplace**

Entendre appears in Anthropic's Claude marketplace at claude.com/marketplace/plugins/entendre. Its tagline is "Manage accounting and reporting with agents," and the page carries an "Add to Claude" button.

*What it connects.* The listing says Entendre links Claude to Entendre's Unified API. An API, or application programming interface, is the channel through which one program requests data or actions from another. The stated purpose of this connection is to let a user work across their accounting data from a single conversation.

*What it covers.* Entendre's listing names seven activities:

1. Browsing accounts
2. Querying transactions
3. Reviewing balances
4. Classifying activity
5. Creating journal entries
6. Generating reports
7. Keeping the general ledger in sync

Two accounting terms on that list need a short gloss. A journal entry is the record of a transaction in a company's books, and the general ledger is the main record in which those entries are gathered by account. According to the listing, a user can do all seven things without exporting data or switching tools.

*Which tools it names.* Under the heading "Tools," the Entendre page gives three identifiers:

- `list_directory`
- `read_file`
- `execute_code`

Each appears by name only, with no description attached. None of the three is named after a particular accounting task, so the seven activities and the three tools are separate lists on the page.